**I work in finance, not engineering. Am I right that Major, the app builder on the Claude Marketplace, is meant for people like me too?**

Yes. Major's Claude Marketplace listing calls it a governed platform on which anyone at a company can build, ship, and run internal apps, workflows, and AI agents. Finance is one of three groups the listing names as users, alongside operations and go-to-market teams, and it says these teams use Major to build their own tools. The word "governed" refers to the other half of the arrangement: IT stays in control while the business teams do the building.